**Test capture on Claude Fable 5.2 is thin on reasoning. OK to rewrite the system prompt and trim the tools while re-recording?**

Leave those alone. For a capture made specifically to test your harness against the Claude API's preserved-thinking check (which verifies replayed `thinking` blocks against the earlier conversation), two levers put thinking into the assistant turns. Drive the conversations with tasks that need reasoning, or capture with `output_config.effort` raised, which on Claude Fable 5.2 means `"max"`:

```json
{"output_config": {"effort": "max"}}
```

Everything else in the requests should stay exactly as production sends it, including the `system` prompt, the `tools` and the way your code handles history. Afterward, count the thinking blocks in the new capture to confirm that there is something to replay.